An associate on an equity research desk has a folder of chart images for a new coverage report and wants one plain list that shows which charts the report needs. The initiating-coverage skill, part of the equity-research plugin in Anthropic's financial-services repository, produces that list in Step 5 of Task 4 (Chart Generation). The skill tells Claude to run a Python function, `create_chart_index()`, which writes a text file named `chart_index.txt`. The file lists the 4 mandatory charts first, then the 25 required charts, then the 10 optional charts. Required and optional entries pair a file name with a title. The file opens like this:

```python
with open('chart_index.txt', 'w') as f:
    f.write("CHART INDEX FOR [COMPANY] EQUITY RESEARCH REPORT\n")
    f.write("=" * 60 + "\n\n")
    f.write("4 MANDATORY CHARTS (Must be present):\n")
```

When the function finishes, it prints "✓ Created: chart_index.txt".